**Q: I use a screen reader with Claude Code in VS Code. Can I jump to the latest reply by keyboard? And how do I pick where an always-allow rule gets saved without a mouse?**

Claude Code 2.1.268 (September 10, 2026) added a feature for each need to the VS Code extension, aimed at keyboard and screen reader users. The "Claude Code: Focus last message" command moves keyboard focus to the newest message in the conversation. For always-allow permission rules, the Left and Right arrow keys change where the rule is saved. You need 2.1.268 or later to have both.